**My plugins folder won't load with --plugin-dir, and there's no error**

*I have a repo with a `marketplace.json` and three plugins under `plugins/`. I ran Claude Code with `--plugin-dir` pointed at the repo. Nothing loads, nothing complains. Bug?*

This is expected behavior. In Claude Code, `--plugin-dir` expects a single plugin's root directory: the folder that holds `.claude-plugin/plugin.json` along with component directories like `skills/`. You gave it a marketplace root. The flag doesn't make Claude Code read `marketplace.json`, so it never discovers the plugins under `plugins/`, and it reports no error about that.

You have two fixes. Aim the flag at the folder of one specific plugin:

```bash
claude --plugin-dir ./plugins/my-plugin
```

Alternatively, add the marketplace to Claude Code so that the plugins come from there.